The `tools`, `skills`, `mcp_servers` and `metadata` fields of an agent in Claude Managed Agents (beta) each have a size limit in the CreateAgent request:

| Field | Limit |
| --- | --- |
| `tools` | 256 entries |
| `skills` | 500 entries |
| `mcp_servers` | 20 entries, with unique names |
| `metadata` | 16 key-value pairs |

Inside `metadata`, a key can be up to 64 characters long and a value up to 512 characters.